**Missed cards return in four hours**

A card that a law student misses comes back soon, at today +4 hours, and loses one progress level. That applies to both the `wrong` and `don't know` self-assessments; with `wrong`, a review card falls to learning, a learning card falls to new, and a new card has nowhere lower to go. A half-remembered card, rated `partial`, keeps its bucket and reappears after +1 day. These rules come from the drill mode of the flashcards skill in Anthropic's claude-for-legal law-student plugin.